Key deletion in AWS KMS has a severe consequence when the key is attached to a workspace on Claude Platform on AWS through customer-managed encryption keys (CMEK). Once that key is deleted, Anthropic has no means of recovering the data it protects. Because an attached key also can't be removed from the workspace or replaced with another, there is no way to move the workspace onto a different key ahead of a deletion.